The environment IAM actions on Claude Platform on AWS control access to Claude Managed Agents environments. Six of them map to the top-level routes as follows:

| IAM action | Route |
| --- | --- |
| `CreateEnvironment` | `POST /v1/environments` |
| `ListEnvironments` | `GET /v1/environments` |
| `GetEnvironment` | `GET /v1/environments/{id}` |
| `UpdateEnvironment` | `POST /v1/environments/{id}` |
| `ArchiveEnvironment` | `POST /v1/environments/{id}/archive` |
| `DeleteEnvironment` | `DELETE /v1/environments/{id}` |

CloudTrail assigns the Data event type to every environment route, including the work routes under `/v1/environments/{id}/work`.